Working through a project with Claude, a person states a need, judges the quality of the response, improves it in light of that judgment, and then brings in their own expertise. They do this again for the next task, and keep going until the whole project is finished. The steps are named Describe, Discern, Refine and Integrate, and the AI Fluency Framework on Claude Academy calls the repeating cycle the Description-Discernment loop.